The single-agent-loop skill (Anthropic's anthropics/single-agent-loop-kit) gives Claude a fixed routine for each change in the plan. Claude makes the one change on its own branch or commit, runs the eval as the next variant, and runs `scripts/compare.py` against the last variant that was kept. It then checks in with the comparison and says whether it would keep, fix or revert, or rerun when the result is unclear. The person makes that call. Afterwards Claude ticks the item in `single-loop/PLAN.md` and fills in its section under "Changes" with the numbers and the decision.